**An activity log with holes in it**

Some rows in Tomasz's activity log never get an outcome. He builds internal software for a freight company, and his log pairs each built-in tool call made by the dispatch agent with its result. His listener looks only for `agent.tool_result`.

The agent runs on Managed Agents on Amazon Bedrock (beta Claude API), and Tomasz reads its events from the Stream Events endpoint, `GET /anthropic/v1/sessions/{session_id}/events/stream`. On that stream, the result of a built-in tool call can come under two names: `user.tool_result` or `agent.tool_result`. A client has to handle both. His Python check needs to accept either name:

```python
def is_builtin_tool_result(event_type: str) -> bool:
    return event_type in ("user.tool_result", "agent.tool_result")
```

Listening only for `user.tool_result` would leave the opposite gap, since results delivered under the other name would be missed.